**Q: How does Clinical Trial Forecast know which registry searches to run, and what does a query contain?**

The file `registry/queries.json` lists each group's queries. It drives the registry search step of the Clinical Trial Forecast skill in Anthropic's anthropics/life-sciences repository, a step that applies only to runs with an outside registry route. Each query has two parts. The first is `params`, which holds the condition or intervention, status, phase, `study_type`, and `advanced_query`, written in the registry's `AREA[...]` syntax. The second is `api_url`, a ready-made address for the query.